**Q: An outside partner gets "Can't sign in to" plus our app name on Claude's approval page. What fixes it, and is there any risk?**

People outside your Claude Console organization see that message when the OAuth app's **Who can link** setting is limited to your organization. Open the app to other people. If Anthropic has approved the app, anyone can sign in after a few minutes. If it hasn't, only test users can sign in until it does, and that's the risk: members who aren't test users lose sign-in when you open an unapproved app. You can keep up to 10 of them as test users by adding them in the same save. Signing in with Claude is in beta.